A postdoc about to start her own lab has several good project ideas and a nagging sense that she hasn't worked out what she cares about most.

Phase 7, Value System Discussion, of the Optimization Function Selection reference in Anthropic's bio-research plugin (scientific-problem-selection skill) directs Claude to discuss the user's belief system through four reflection questions:

1. What drives the user: discovery and understanding, enabling others, solving problems, or building things?
2. What would make them proud: a paper in Cell/Nature/Science, a tool used by hundreds of labs, a treatment reaching patients, or opening a new field?
3. How do they want to be remembered, for example "Discovered X" or "Solved problem W"?
4. Whose approval matters: senior scientists, the broader community, practitioners who use tools, or people whose lives are improved?

The skill asks because it holds that "value is in the eye of a belief system."